A print shop's tool server sends a job to the press and then calls an internal invoicing service. When that service rejects its credentials, the handler passes the `401` straight back to the calling agent, and 500 posters get printed a second time.

The caller is a self-hosted Claude Managed Agents deployment, using an access token obtained with a workload authorization grant. For an MCP server in this setup, the right response depends on whether the tool has started.

Before it starts, the server answers `401` to a missing or invalid token and `403` to a missing scope. After it has started, the server reports any failure as a tool error instead. Otherwise the deployment can send the request again, and the tool runs twice. The fix is to catch the invoicing failure inside the print tool and return it as a tool error.